**Turning the key back on puts everything back as it was, right?**

Ours was disabled over a weekend by mistake, and I told my manager it's a clean undo.

**Answer:** It's close to an undo, with two exceptions. Re-enabling a customer-managed key (CMEK), or restoring Anthropic's access to it, lets Anthropic decrypt the protected data again on Claude Platform. A CMEK is the encryption key you hold in your own key management service.

First, requests that failed while the key was revoked or disabled aren't retried, so send again any that you still need. Second, retention periods keep running while the key is off, so the weekend counted toward them. Organizations use CMEK through Enterprise Data Controls or through the Enterprise Frontier Safeguards beta.